Working through old defect logs, a continuous improvement lead hits an entry that describes a bad part but never says how many were found. It is tempting to type 1 and move on. The NCR contract in Anthropic's claude-for-manufacturing plugin rules that out for a nonconformance report (NCR): `qty_found` is null when the underlying record does not say how many parts were found, never a number filled in. In that case `qty_found_reason` becomes required and must say what the record holds instead. Using the contract's own example wording:

```yaml
qty_found: null
qty_found_reason: "NCR-2026-0141 records no count; its only figure is one measurement in free text"
```

The `qty_found` field itself is still required; what changes is that its value is null and the reason travels with it.